# How to instrument a Claude API application before cutting its cost

Measurement in a Claude API cost project happens at three points: in the application, in an eval runner, and in the usage and cost reports after cutover.

**1. Log usage in the application.** If nothing records token usage today, write out `response.usage` after each call. In Python, with `response` as the object the API call returned and `logger` as your own logger:

```python
logger.info("claude usage: %s", response.usage)
```

Ship this as its own diff. It counts as a free win, a change that does not reduce output quality, and it becomes the measurement channel for every later lever when usage and cost reports are not available.

**2. Capture the same field in the eval runner.** The runner is a script that sends a frozen set of requests through a single configuration. For every input it saves the output and its `response.usage`, and at the end it reports two figures, pass rate and cost per task. Keep it to one configuration per invocation. Comparing several configurations is then a loop around the script.

**3. Confirm the result in the reports.** Eval results decide whether a lever is kept, but the saving is confirmed in the usage and cost reports once production has cut over. This read is valid only for traffic that can be attributed to the application, so check whether its API key is shared. Build the before and after periods alike:

- Take both from one API.
- Use one bucket width.
- Place both ends of each period on bucket boundaries.
- Set `ending_at` no later than a `data_refreshed_at` value you have already observed.